Kenji's market-analysis agent has Claude run code that searches the web and opens pages. The responses arrive full of raw result blocks, which he strips out with his own script. He wants the API to leave them out, but his current tool versions offer no such setting.

The setting is `response_inclusion`, an optional field in the beta Messages API that takes `"full"` or `"excluded"`. Only `web_search_20260318` and `web_fetch_20260318` accept it. The earlier web search and web fetch versions, including `web_fetch_20260309`, do not have the field, so Kenji updates both `type` values:

```json
[
  {"type": "web_search_20260318", "name": "web_search", "response_inclusion": "excluded"},
  {"type": "web_fetch_20260318", "name": "web_fetch", "response_inclusion": "excluded"}
]
```

The field concerns results consumed by a completed `code_execution` call in the same turn. Results from direct calls, or from paused `code_execution` calls, always come back in full.